**`client.Beta.Files.ListAutoPaging`, one Managed Agents session only. What goes in the params?**

Two fields of `anthropic.BetaFileListParams`. `ScopeID` takes the session ID, wrapped in `anthropic.String`, and restricts the listing to that session's files. `Betas` takes a slice of `anthropic.AnthropicBeta` values holding the managed-agents beta constant, `anthropic.AnthropicBetaManagedAgents2026_04_01`. In the Anthropic Go SDK, the session ID is not a positional argument on this method: the call receives the context and the params struct, and it returns an iterator over the files.

```go
params := anthropic.BetaFileListParams{
    ScopeID: anthropic.String(session.ID),
    Betas:   []anthropic.AnthropicBeta{anthropic.AnthropicBetaManagedAgents2026_04_01},
}
files := client.Beta.Files.ListAutoPaging(ctx, params)
for files.Next() {
    fmt.Println(files.Current().ID)
}
if err := files.Err(); err != nil {
    panic(err)
}
```